**Q: Does Claude's thinking use up context? And do old thinking blocks stick around?**

A: Thinking does count against the context window on the Claude API, and the way it counts follows documented rules. For older thinking, the answer depends on the model. Thinking blocks are the parts of a response that carry Claude's thinking, and which earlier ones are kept differs from one Claude model to another. A context estimate worked out for one model therefore may not carry over when you switch. To plan a long conversation, check two things in Anthropic's reference on thinking context and caching: how thinking counts against the window, and which earlier thinking blocks your specific model keeps.